"How do I know Claude's actions are really being reviewed before they run?" asked Darius, a site reliability engineer. His laptop connects Claude Code straight to Claude Models on Google Cloud (Anthropic managed), the Anthropic-run Claude API reached through a Google Cloud project, with no proxy in between.

He is asking about auto mode checks: in auto mode, Claude Code by default asks this provider to check Claude's actions before they run. For a direct connection, the test for the main conversation is:

1. Use Claude Code v2.1.319 or later.
2. Send a prompt in auto mode and wait for the reply.
3. Run `/status`.
4. Look for `Enabled` in the **Auto mode server** row.

His colleague in another office sends requests through a gateway. The test depends on how Claude Code connects, so for a gateway or proxy she follows the "Debug auto mode checks" procedure instead.